**Q: `ext-apps` and `ext-auth` are Stable now. When can their specs change next?**

Their next revision is keyed to the next core Model Context Protocol revision. SEP-3392 (Extension Lifecycle, created 2026-09-25) classified both repositories as Stable and applied the Stable revision rules to them from the moment the SEP reached Final status. The specifications they had already published keep their content.

Under those rules a published revision is immutable, and a new one appears only together with, or after, a new core protocol revision is released as Current. Proposed changes collect in a `draft/` directory, where implementers can read them before they take effect. The one exception is editorial fixes that alter no requirement on any implementation, which may be made at any time.